Two services power a legal-research product, one in Python and one in TypeScript. Both let long document-indexing jobs finish in the background while Claude keeps answering. The lead developer wants to try a beta feature and has budgeted a week to rewrite both loops.

The change is much smaller. These loops use async tools on the Claude Messages API, which rest on two things: the `status` field on a `tool_result` (for example `"running"`) and the wait tool that Claude calls when it has nothing else to do until a result arrives. In the Python and TypeScript SDKs, the beta types include both.

Only two things in each program change. The request becomes `client.beta.messages.create`, sent with the beta feature's header, and the type names switch to their beta versions, such as `BetaMessageParam` in Python or `Anthropic.Beta.BetaMessageParam` in TypeScript. The code that tracks running calls and answers waits stays put.